BYOS, short for Bring Your Own Storage, is a Zoom Video SDK feature in which Zoom saves cloud recordings directly to the customer's Amazon S3 bucket, with no downloading required. The `build-zoom-video-sdk-app` skill in the partner-built Zoom plugin for Claude gives two prerequisites. One is a Video SDK account with the Cloud Recording add-on, which Universal Credit includes. The other is an AWS S3 bucket.